The **Marketplaces** tab in Claude Code's `/plugin` panel holds the auto-update switch for each plugin marketplace. In a session, run `/plugin`, go to that tab, and select a marketplace to open its menu, where auto-update can be turned on or off. With it on, plugins installed from that marketplace update automatically.

```text
/plugin
```